# Operating rules for a long-running Claude Mythos 5.2 service

These rules are for engineers who maintain a Messages API service that has moved from Claude Mythos 5 to `claude-mythos-5-2`.

**Rule 1: check for a refusal first.** When `stop_reason` is `"refusal"`, read `stop_details.category` before touching the response content.

**Rule 2: return thinking blocks intact.** Every `thinking` block that Claude Mythos 5.2 produced goes back on each later turn exactly as received. Empty blocks are no exception.

**Rule 3: record which account produced a conversation.** Replays belong on that account or on one linked to it. When another account produced the Claude Mythos 5.2 thinking blocks, the API drops them.

**Rule 4: only append to history.** A service that constructs its own `messages` array must be tested against `claude-mythos-5-2` for edits to earlier turns, since such edits invalidate the thinking blocks after them. Each `prefix_binding_mismatch` entry that the test reports needs a fix. Append-only history has a second benefit, which is a prompt cache that stays warm.

**Rule 5: update the advisor along with the executor.** The advisor tool (beta) pairs the model that handles the request, called the executor, with a second model. When Claude Mythos 5.2 is the executor, only two values are valid for the advisor's `model`: `claude-fable-5-2` and `claude-mythos-5-2`.

**Rule 6: replace old measurements.** Run the effort sweep again to compare effort levels on Claude Mythos 5.2, and set fresh baselines for cost and latency. System prompts, skills and other instructions written for earlier models also get a review.